Ten minutes before a partners' meeting, an accountant named Olu needs a quick picture of the firm's prospective clients in GoHighLevel: who is at which step, what each is worth and how long each has been waiting there.

That overview is the job of `show-pipeline-board`, one of six skills in MakeBox's Sales Pipeline for GoHighLevel plugin for Claude. It presents the GoHighLevel sales pipeline as a board carrying four kinds of information: stages, deals, values and days in stage. "Days in stage" answers Olu's question about waiting time, since it shows how long a deal has been at its current step. The skill is used when someone asks to see their pipeline, deals, opportunities, stages or what is open, so a request to Claude such as "Show me what's open" matches it.